For monitoring events across a Zoom account, or for processing them on a backend, the Zoom plugin for Claude points to webhooks: events that Zoom sends to a server over HTTP. Building this starts with the plugin's `zoom-rest-api` skill and continues with its `webhooks` skill. In the plugin's guide to retrieving meeting details and subscribing to events, this approach is labeled Pattern 1, server-side webhooks (HTTP).